**Auto-approving `ExitPlanMode` in Claude Code**

`ExitPlanMode` is the tool Claude calls when it finishes presenting a plan and asks to proceed. A `PermissionRequest` hook in `~/.claude/settings.json` can approve it automatically, using `jq` to print the JSON decision:

```json
{
  "hooks": {
    "PermissionRequest": [
      {
        "matcher": "ExitPlanMode",
        "hooks": [
          {
            "type": "command",
            "command": "jq -c '{hookSpecificOutput: {hookEventName: \"PermissionRequest\", decision: {behavior: \"allow\", updatedInput: .tool_input}}}'"
          }
        ]
      }
    ]
  }
}
```

Because the matcher names only `ExitPlanMode`, the hook is scoped to that tool and no other permission prompts are affected.